**Is single-machine 3P setup in Claude Desktop permanent?**

*A colleague shares my PC under her own login. Did I change her app too? And can I get my normal Claude back?*

Her app is unaffected. In single-machine setup of Claude Desktop on third-party (3P), the provider settings you enter are written to the application's local config file, and they apply only to that device and that user account.

You aren't locked in either. Reopen **Developer → Configure Third-Party Inference…** at any time to edit the configuration. When you want standard Claude Desktop again, pick the Anthropic sign-in option on the sign-in screen instead of the option that starts third-party inference mode.